**Tracing why a script's open calls all got error results**

All the open calls of one script were closed with error results, and nobody interrupted the agent. For a Claude Managed Agents (beta) session with async tools, check several causes. Memory is one, when the thread's open scripts together pass their limit. The budget is another, through its rules at the cap. The agent may have made the decision itself, or the server may have been unable to resume the script. Some errors have this effect too, as does a non-budget stop that fails a workflow run's thread. What these cases share is that the server ended the script, which closes its calls.